Annotations, data masking and remote assist in a Zoom Cobrowse SDK integration are tested once a session has connected and the agent sees the customer's page. Reaching that state takes two separate browsers, although an incognito window paired with a normal one also serves. The customer side starts the session and shows a 6-digit PIN, and the agent side connects by typing the same PIN into the agent page. This procedure is the testing step given by the zoom-cobrowse-sdk skill, which ships in the partner-built Zoom plugin in the anthropics/knowledge-work-plugins repository.